# The Safe Harbor Rule in Anthropic's tax-season-organizer Skill

A safe harbor, in estimated tax, is a level of payment that avoids underpayment penalties. The tax-season-organizer skill in Anthropic's small-business plugin states the rule in its calculation-assumptions reference, whose figures are for the 2025 tax year. Total estimated payments must be at least the lesser of two amounts:

- 100% of prior-year tax liability, or 110% if prior-year adjusted gross income (AGI) exceeded USD 150,000
- 90% of current-year tax liability

Consider an illustrative owner with a prior-year liability of USD 20,000, prior-year AGI above USD 150,000, and a current-year liability of USD 30,000. The first test gives USD 22,000 and the second gives USD 27,000, so the threshold is USD 22,000.

Claude is told to note this rule in every output, and the skill says the owner's accountant should confirm the prior-year tax figures on which the first test rests.

Prior-year data also explains the skill's position on penalties. The reference says underpayment penalty and interest are worked out quarter by quarter on Form 2210 using prior-year figures the skill lacks. For that reason Claude's instruction is to say that a penalty applies and to leave the amount unestimated.

The current-year side has gaps of its own, because the skill's estimate omits certain deductions. The reference notes that the qualified business income (QBI) deduction under Section 199A can reduce federal tax by up to 20%, and that retirement contributions such as a SEP-IRA or Solo 401k can significantly reduce the self-employment tax base. The estimate includes neither one.